Shared context is one of the three key capabilities of a multiplayer agent, an AI agent that operates as itself within a team. Its role, as the Claude Academy course Building Effective Human-Agent Teams explains, is to keep the agent current: the context that the team shares is what keeps the agent up to date. The other two capabilities are shared memory and the agent's own identity and credentials.